For a wind farm operator's maintenance assistant, a developer has sketched a small dispatcher that would read each incoming tool call and forward it to either the manuals server or the turbine-log server. Both live on the internal network and speak the Model Context Protocol (MCP).

With an MCP tunnel on Claude Platform, currently a research preview, that dispatcher is unnecessary. Each MCP server that the operator exposes receives a hostname beneath the tunnel domain. Anthropic's proxy, one of the two tunnel components running inside the operator's network, looks at the hostname of a request and sends it on to the matching upstream MCP server.

The manuals server could be reached as `docs.<your-tunnel-domain>`, and the log server would have a different hostname under the same domain. Choosing a server is then a matter of addressing the right hostname.